**Q: How do the Zoom SDK DLLs end up next to my build output in the Windows .NET solution?**

A post-build event copies them. The Zoom plugin's SDK wrappers guide gives one `xcopy` command for its Windows .NET solution, in which a C# app uses a C++/CLI wrapper over the native Zoom SDK. The command takes every `.dll` file in the solution's `sdk\x64\bin` folder, where the SDK's runtime DLLs are kept, and copies them to the output directory. `$(SolutionDir)` supplies the start of the path being copied from, `$(OutDir)` is the destination, and the command runs with the `/Y` switch.

```batch
REM Copy SDK DLLs to output directory
xcopy /Y "$(SolutionDir)sdk\x64\bin\*.dll" "$(OutDir)"
```